**Q: `nvm use 20` changes variables I don't want to list by hand. How do I carry all of them from a Claude Code SessionStart hook into Claude's later commands?**

Snapshot the exported variables before and after the setup, then append the difference to `CLAUDE_ENV_FILE`, the file where a hook persists variables for the shell commands Claude runs later in the session:

```bash
#!/bin/bash

ENV_BEFORE=$(export -p | sort)

source ~/.nvm/nvm.sh
nvm use 20

if [ -n "$CLAUDE_ENV_FILE" ]; then
  ENV_AFTER=$(export -p | sort)
  comm -13 <(echo "$ENV_BEFORE") <(echo "$ENV_AFTER") >> "$CLAUDE_ENV_FILE"
fi

exit 0
```

Swap the two nvm lines for whichever setup commands modify your environment. The comparison captures all of their environment changes without your naming each variable.